SEP-2106, a Model Context Protocol (MCP) proposal created on 2026-01-06, gave three reasons for allowing arrays in `structuredContent`, the structured value of a tool result. The object-only rule added unnecessary nesting to responses, conflicted with common REST API patterns, and prevented direct schema validation of array responses. Its example was a weather tool returning hourly forecasts, whose natural response is a list:

```json
[
  { "hour": "09:00", "temp": 68, "conditions": "sunny" },
  { "hour": "10:00", "temp": 72, "conditions": "partly cloudy" },
  { "hour": "11:00", "temp": 75, "conditions": "cloudy" }
]
```